**What does a bare-bones agent definition look like in Claude Managed Agents, and what comes back?**

A minimal one has a `name`, a `model` and a `tools` list, posted to `/v1/agents` with the beta header. This example uses `claude-opus-5-6` and the `agent_toolset_20260401` toolset:

```bash
curl -X POST https://api.anthropic.com/v1/agents \
  -H "Content-Type: application/json" \
  -H "x-api-key: $ANTHROPIC_API_KEY" \
  -H "anthropic-version: 2026-10-21" \
  -H "anthropic-beta: managed-agents-2026-04-01" \
  -d '{
    "name": "Coding Assistant",
    "model": "claude-opus-5-6",
    "tools": [
      {
        "type": "agent_toolset_20260401",
        "default_config": { "permission_policy": { "type": "auto" } },
        "configs": [
          { "name": "web_fetch", "enabled": false },
          { "name": "web_search", "enabled": false }
        ]
      }
    ]
  }'
# -> { "id": "agent_abc123", ... }
```

The response contains an ID such as `agent_abc123`, which you pass when starting a session. Both web tools are off here. The `auto` permission policy means that a tool call can pause and wait for your approval.